Snow reports for a chain of ski resorts are written by Claude on Amazon Bedrock at a privately negotiated rate. The developer wants to move the work to Claude Platform on AWS before the lifts open and sort out the commercial paperwork later in the season.

That order would lose money. On Claude Platform on AWS, discounts can't be applied retroactively to usage incurred before the private offer is accepted, so reports generated in the gap would stay undiscounted. Because the company already has an Amazon Bedrock private offer, its first step is to contact its Anthropic or AWS account representative, before getting started, so that the discounts are applied correctly. Traffic should move only after the private offer has been accepted in AWS Marketplace.